The Android Lifecycle Workflow in the Zoom plugin for Claude lists three inputs for joining a Zoom Video SDK session: the session name/topic, a display name, and the token. Joining is step three of its operational sequence, which words it as "Join session with session name/topic, display name, and token." The token is the one that the Android app requested from its backend in step one. The plugin sits in the partner-built folder of Anthropic's knowledge-work-plugins repository.